# Design note: when to use `thread` with threshold compaction

An agent on the Claude Messages API can keep its conversation in a message thread, which the API stores, or send the full conversation on each request without `thread`. Threshold compaction (beta, the `compact_20260112` edit) summarizes context at a token trigger. On threads it is available on the Claude API, Claude Platform on AWS, and Claude in Microsoft Foundry, in one form: `pause_after_compaction` set to `true` and no `instructions`.

**Model selection.** Claude Opus 4.5, Claude Sonnet 4.5, and Claude Haiku 4.5 are not options for a compacting thread, because a request with the edit gets a 400 error on them.

**Request builder.** Define the edit once and attach it to every request on the thread, so none that contains a `compaction` block goes out without it. Omitting it from such a request produces a 400 error.

```json
{
  "context_management": {
    "edits": [{ "type": "compact_20260112", "pause_after_compaction": true }]
  }
}
```

**Task budgets.** Keep the `task-budgets-2026-03-13` beta header off compacting threads. It can cause the block to hold a value in `encrypted_content`, and a create request containing that block is answered but never stored. Workloads that depend on task budgets send the conversation without `thread`.

**Fallback path.** A `compaction` block can come back with no summary. The application then has three choices: repeat the request (with an unchanged `previous_message_id` for a continue request), supply a summary of its own, or send everything without `thread`. The last one accepts `instructions`, which the thread form of the edit doesn't, and it requires a local copy of the full conversation.